Merit calls on an inbound demand letter belong to counsel, so the triage Claude drafts is only an intake scan and options analysis. Counsel must confirm the rating of substantial, debatable, weak or frivolous, and the recommended option from A to D; both are marked with `[SME VERIFY]` flags. Cited authorities each bear `[SME VERIFY: applicability / currency / jurisdiction]`. The `/demand-received` skill, in the litigation-legal plugin of Anthropic's claude-for-legal repository, announces this limit with the template heading "READ FOR TRIAGE, NOT OPINION."